**My scheduled task in Claude Code Desktop keeps getting skipped, and even Run now does nothing. The app is open and the computer is awake. Could the model matter?**

It could. When the model selected for a scheduled task requires usage credits on your plan, Claude Code Desktop can skip that task's runs. The skipping covers manual starts too, so clicking **Run now** may not start a session.

The fix is on the task's detail page. In the **Code** tab, click **Scheduled** in the sidebar (**Routines** if your app shows the earlier name), then click the task. From there you have two choices: switch the task to another model, or choose to continue with usage credits.